**Changing one tracing option in Java while keeping the environment's options**

A developer using the Anthropic Java SDK may want to set a single OpenTelemetry option in code and retain the rest of what `fromEnv()` loaded. The approach is to derive the new options from the environment-based ones and hand the result to the client builder's `.openTelemetry(...)` method. The base object comes from `OpenTelemetryOptions.fromEnv()`, and `toBuilder()` opens it for edits.

```java
var envOptions = OpenTelemetryOptions.fromEnv();
var customized = envOptions.toBuilder()
    .tracerProvider(tracerProvider)
    .build();
var client = AnthropicOkHttpClient.builder()
    .fromEnv()
    .openTelemetry(customized)
    .build();
```